Sign-up from your connector, the signing in with Claude beta feature that shows a **Continue with Claude** dialog box to people who add your connector, is turned off through Anthropic support. Contact support to request it. The change takes about 2 hours, the same approximate delay that applies when the dialog box is turned on.